**I've always redefined a marketplace in a second Claude Code settings file with only the changed fields and let the rest merge in, auth headers included. Does that still work?**

No, not since v2.1.228. When more than one Claude Code settings file defines an `extraKnownMarketplaces` entry under the same marketplace name, Claude Code uses the entry from the highest-precedence file whole. It replaces the lower-precedence entry and inherits none of its fields. As a result, a redefinition can't combine one file's `source.headers` credential with a URL that another file controls.

The behavior you remember is from before v2.1.228, when Claude Code merged same-name entries field by field and a higher-precedence entry could pick up fields it didn't set, including another file's `headers`. Write every field you need into the winning entry.